Three artifact abilities became switchable in third-party (3P) Claude Desktop deployments on 2026-12-10, with v19.9903.0, and each is turned off with `false`. To keep live artifacts from asking Claude, the key is `artifactsClaudeEnabled`. To keep live artifacts away from people's connectors, it is `artifactsConnectorsEnabled`. To prevent adding or choosing a design system for Design and Slides, the key is the beta setting `artifactsDesignSystemsEnabled`.